# Migration log: moving a shipment extractor from Go to Java

Our extractor sends Claude Opus 5.6 (`claude-opus-5-6`) a raw JSON schema through structured outputs, the Claude API feature that makes the response follow that schema. These notes record what the request side became in Java.

**Before, with the Claude Go SDK.** The `OutputConfig` field of `anthropic.MessageNewParams` held an `anthropic.OutputConfigParam`. Its `Format` was an `anthropic.JSONOutputFormatParam`, whose `Schema` was a `map[string]any`:

```go
OutputConfig: anthropic.OutputConfigParam{
	Format: anthropic.JSONOutputFormatParam{
		Schema: map[string]any{
			"type": "object",
			"properties": map[string]any{
				"carrier_name": map[string]string{"type": "string"},
				"delayed":      map[string]string{"type": "boolean"},
			},
			"required":             []string{"carrier_name", "delayed"},
			"additionalProperties": false,
		},
	},
},
```

We looped over `message.Content` with a type switch on `block.AsAny().(type)` and unmarshaled the `anthropic.TextBlock` text into a struct with tags such as `json:"carrier_name"`. We never needed the SDK to transform the map. In Go, that requires `BetaJSONSchemaOutputFormat()` on the beta API.

**After, with the Claude Java SDK.** A builder replaces the map literal:

```java
AnthropicClient client = AnthropicOkHttpClient.fromEnv();

Map<String, Object> properties = new LinkedHashMap<>();
properties.put("carrier_name", Map.of("type", "string"));
properties.put("delayed", Map.of("type", "boolean"));

JsonOutputFormat.Schema schema = JsonOutputFormat.Schema.builder()
    .putAdditionalProperty("type", JsonValue.from("object"))
    .putAdditionalProperty("properties", JsonValue.from(properties))
    .putAdditionalProperty("required", JsonValue.from(List.of("carrier_name", "delayed")))
    .putAdditionalProperty("additionalProperties", JsonValue.from(false))
    .build();

OutputConfig outputConfig = OutputConfig.builder()
    .format(JsonOutputFormat.builder().schema(schema).build())
    .build();

MessageCreateParams createParams = MessageCreateParams.builder()
    .model(Model.CLAUDE_OPUS_5_6)
    .maxTokens(1024)
    .outputConfig(outputConfig)
    .addUserMessage("Summarize: Northline Freight reports a two-day delay.")
    .build();
```

**What mapped to what.**

- Every top-level key of the Go map became one `putAdditionalProperty` call, with its value wrapped in `JsonValue.from`.
- `map[string]string{"type": "string"}` became `Map.of("type", "string")` inside a `LinkedHashMap`.
- The `[]string` for `"required"` became `List.of(...)`.
- `JsonValue` is imported from `com.anthropic.core`, while `OutputConfig` and `JsonOutputFormat` live in `com.anthropic.models.messages`.